**Tracking the cost, latency and model of each Cowork request**

An organization on a Team or Enterprise plan that exports Cowork events through OpenTelemetry gets one record for every API request made to Claude. That record gives the estimated USD cost in `cost_usd` (an approximation, not official billing data), the milliseconds the request took in `duration_ms`, the model in `model` (such as `claude-sonnet-5`), token counts, and `"fast"` or `"normal"` in `speed`. It also includes the standard attributes, an ISO 8601 `event.timestamp`, and the ordering counter `event.sequence`. The event is named `api_request`.